# Design note: memory boundaries in Claude Tag and where they have exceptions

Claude Tag separates its memory according to where in Slack it is working. This note lists the boundaries, then two conditions that weaken them.

## Boundaries

Channel notes hold what applies to a single channel, and workspace notes hold what applies across the workspace.

- **Public channel:** Claude reads both kinds and can save to either.
- **Private channel:** Claude reads both kinds, but the workspace notes are read-only, so it saves only to that channel's notes.
- **Group DM:** Claude reads and saves that group DM's notes and nothing else.
- **One-to-one direct message:** each conversation has separate notes. They are stored with the workspace instead of the person's Claude account, so they are deleted when an Owner disconnects the workspace. A person disconnecting their own Claude account in Slack doesn't delete them.
- **Other workspaces:** these stay separate.

## Exception: timing

When a public channel becomes private, or when a guest joins a channel, the memory limits lag behind the change. Claude must first receive the change from Slack and finish processing it. During that interval, Claude can still follow the earlier rules.

## Exception: shared infrastructure

In a self-hosted environment, sessions run on the organization's own runners. Shared containers leave behind session transcripts and Claude Tag memory, and that includes memory from private channels and group DMs. A later session on the same container or disk can read that material and change it. Anthropic strongly recommends one fresh container or VM per session to prevent this risk.